**Delete Code Artifact on an already-deleted Artifact**

Delete Code Artifact (`DELETE /v1/compliance/apps/code/artifacts/{artifact_id}`) in the Claude Compliance API returns 404 when it is called again for a Code Artifact that has already been deleted. The repeated call does not give a second 200. A 403 with error code `deletion_not_allowed` takes the place of this 404 when the server cannot delete in every organization that the API key reaches.